Six kinds of outside tool can be connected to one of Anthropic's plugins for design work: a chat tool, a design tool, a knowledge base, a project tracker, a user feedback tool and a product analytics tool. In the plugin's files these are written as `~~chat`, `~~design tool`, `~~knowledge base`, `~~project tracker`, `~~user feedback` and `~~product analytics`, each placeholder standing in for the product a user actually connects. These six connector categories belong to the design plugin in the knowledge-work-plugins GitHub repository.